**Q: New to Claude here. Where's the button for bringing in memories from another AI tool?**

In Claude's new memory experience, go to Settings > Your Claude and select "Import." In the older Settings layout, the same option is under Settings > Memory. The import flow shows Anthropic's recommended export prompt, which you run in your other AI service, and a text box for pasting the results. Import works on the web and Claude Desktop for Free, Pro, Max, Ultra, Team, and Enterprise plans, and it is experimental. If you see Memory in Settings > Capabilities or a "Generate memory from chat history" setting, you have the legacy experience, where Enterprise imports aren't currently available.